**Claude Tag**

Claude Tag is Claude working inside a Slack workspace. Every interaction follows one pattern: you mention `@Claude` in a message that describes a task, Claude carries out the task in that message's thread, and the result appears in the same thread. As a user you don't install or configure anything. If `@Claude` is in your channel, you can start handing it work. The exception is a workspace where an admin has restricted who can invoke Claude, in which case having Claude in the channel doesn't by itself mean you can use it.